Linked billing, the Claude API beta feature that charges usage to a customer's own Claude organization, can't cover every request. Two kinds can't be billed to a customer: requests for a customer whose organization can't be billed this way, such as one billed through a cloud marketplace, and requests to an endpoint that can't bill a customer, such as Message Batches. To serve either kind, the developer sends them as requests that the developer pays for.